**Why a key config in use should be treated as fixed**

Dmitri administers cloud accounts for an engineering consultancy. During a cleanup, he plans to repoint the encryption key settings that one of his Anthropic workspaces already uses, assuming that they are a private setting of that workspace.

Both parts of the plan clash with how the Claude API handles CMEK external key configs, represented as `ExternalKey` objects. Configs are organization-scoped, and workspaces attach to a config. Once any workspace references a config, its provider fields become effectively immutable, because existing encrypted data needs the config for decryption. A single referencing workspace is enough to trigger this.

Dmitri can inspect the config with `GET /v1/organizations/external_keys/{external_key_id}`. An example response shows `"attachment": {"type": "attached"}` beside the `provider_config` block. For a config that a workspace references, he should treat the provider fields as fixed.